**One path, five spellings: naming patterns in the Environments Work calls**

The two operations calls for self-hosted Claude Managed Agents (beta, header `managed-agents-2026-04-01`) share a path of beta, environments and work, followed by a verb. `stats` reads an environment's queue, and `stop` shuts down one session on a worker. Learning how each client writes the path gives you both calls.

*Lowercase attributes* belong to Python, TypeScript and Ruby: `client.beta.environments.work.stats()` and `client.beta.environments.work.stop()`.

*Capitalized members* belong to Go and C#: `client.Beta.Environments.Work.Stats()` and `client.Beta.Environments.Work.Stop()`.

*Chained method calls* belong to Java and Rust: `client.beta().environments().work().stats()` and `client.beta().environments().work().stop()`.

*Arrows* belong to PHP: `$client->beta->environments->work->stats()` and `$client->beta->environments->work->stop()`.

*Colons* belong to the CLI: `ant beta:environments:work stats` and `ant beta:environments:work stop`.

The response fields of the stats call follow a different grouping. Go and C# again go together, capitalizing every field: `Depth`, `Pending`, `OldestQueuedAt` and `WorkersPolling`. Java pairs with PHP here and not with Rust, and those two rename only the multi-word fields, so `oldest_queued_at` becomes `oldestQueuedAt` and `workers_polling` becomes `workersPolling`.

In Python the stats call takes the environment ID, and the fields are read as attributes:

```python
import os

import anthropic

client = anthropic.Anthropic()

stats = client.beta.environments.work.stats(os.environ["ANTHROPIC_ENVIRONMENT_ID"])
print(f"depth={stats.depth} pending={stats.pending}")
```

Whichever spelling you use, run these calls from monitoring or operations tooling outside the worker host, authenticated with your organization API key.